**Identifying which organization webhook endpoint to update**

A Claude API request that updates an organization webhook endpoint says which endpoint it targets through the URL path, not the JSON body. The endpoint's ID goes in as the last path segment, after `/v1/organizations/webhooks/`, as a string whose length may not exceed 2048. This parameter is named `webhook_endpoint_id`. The update call is in beta, so it needs the `anthropic-beta: webhooks-2026-10-07` header and activation by Anthropic for the organization. Organizations with HIPAA readiness enabled are excluded.